**Configuring Chat, Advanced file analysis, and Cowork in one place**

Three Claude Desktop features, namely Cowork, Chat, and Advanced file analysis, can be configured with a single choice in Claude for Government. Members' apps must be at version 1.52386.0 or newer for it to work. An admin makes the choice on the Config page, using the setting named **Claude Desktop home**, which release 2026.09.16.1 introduced.